**Reading the progress of a Message Batch**

Consider the sample batch returned by `GET /v1/messages/batches/{message_batch_id}` in the Claude API: 100 is reported under `processing`, 50 under `succeeded`, 30 under `errored`, 10 under `canceled` and 10 under `expired`. Those five counts are grouped in one object, named `request_counts`. The batch as a whole is marked `"in_progress"`, a value held in the field `processing_status`. Both belong to the example response of Retrieve a Message Batch in the beta reference.